**What counts as overdue in an employment-legal expansion tracker?**

Under the `expansion-update` skill in the employment-legal plugin of Anthropic's claude-for-legal repository, an item is flagged as overdue when two conditions hold together: its due date has passed, and its status is still `open` or `in-progress`. Work that has started but isn't finished is therefore flagged just like work that hasn't begun.

Claude is told to show each such item in this format:

```
⚠️ Overdue: [item] — was due [date], owner: [owner]
```

The line names the item, the date it was due and who owns it. This check comes after Claude has applied your updates to the tracker, the file that holds the status of the international expansion project.